A knitting-pattern app in Python has Claude Opus 5.6 (`claude-opus-5-6`) pass each pattern to a save tool, and knitters watch the rows arrive live. Three kinds of bug report have come in: patterns cut short, patterns with a missing tail and no error, and a rare crash.

All three trace back to `eager_input_streaming`, the Claude API tool setting that streams a tool's input as it is generated. Once it is on, the server no longer validates that input, and the Python SDK's tolerant parser decides what the app receives:

- Truncated input becomes a partial object. Check `stop_reason == "max_tokens"`.
- Malformed JSON can become a silently truncated object. Validate the parsed input before running the tool.
- Only JSON that the parser cannot read at all raises `ValueError`, from the stream iterator.

An exception handler therefore catches just one of the three cases, and the other two need their own checks.